`{"type": "deny", "reason_code": "high_risk"}`, nested in an `evaluation` of type `auto`, records that the Claude Managed Agents server assessed a tool call as high-risk and refused it. `auto` is the permission policy under which the server evaluates each call. This `agent.tool_use` event shows the denial of a `bash` command:

```json
{
  "type": "agent.tool_use",
  "id": "sevt_01pqr...",
  "name": "bash",
  "input": { "command": "rm -rf /workspace/reports" },
  "evaluated_permission": "deny",
  "evaluation": {
    "type": "auto",
    "evaluated_permission": { "type": "deny", "reason_code": "high_risk" }
  },
  "processed_at": "2026-03-25T14:05:12Z"
}
```